# Plugins in Claude Cowork

A skill in Claude Cowork is one playbook. A plugin is the larger unit: a packaged set of skills built around a job, bundled with the connectors and subagents that those skills depend on.

A subagent is a purpose-built helper that a skill can spin up to handle one part of the work in its own context. A skill with a research step might hand that step to a research subagent, and a drafting step might go to a drafting subagent.

## What a plugin carries

Plugins teach Claude a team's way of working. With a finance plugin installed, Claude knows how that team analyzes equities. With a legal plugin installed, it knows the team's contract playbook. The expertise travels with the install rather than with the person, so a workflow that used to be one person's playbook becomes a shared toolkit that anyone can install.

## What a plugin is organized around

Workflows are the organizing principle of a plugin. Each of these describes a plugin:

- "Renewal prep for our customer success team"
- "Equity research for our fund"
- "The monthly board cycle for the CFO's office"

## Where plugins come from

Anthropic publishes plugins for common knowledge-work roles, among them finance, legal, sales, marketing, customer support and product management. Each one is built and maintained as a starting point. A Cowork user can install one off the shelf and use it as it is, customize it for the team, or build a plugin of their own instead.